**Q: Tool loop with extended thinking: how do I know when to stop?**

Check `response.stop_reason`, the field that says why Claude ended its turn. The Claude Cookbook's multi-tool example for Claude Sonnet 5.5, written with the Anthropic Python SDK, keeps looping as long as the value is `"tool_use"`. Each pass runs the requested tools and sends a follow-up request with the results. A response with any other stop reason is treated as the final answer.

```python
while response.stop_reason == "tool_use":
    # append the assistant turn, run the tools, append the results
    response = client.messages.create(
        model="claude-sonnet-5-5",
        max_tokens=16000,
        thinking={"type": "adaptive", "display": "summarized"},
        output_config={"effort": "xhigh"},
        tools=tools,
        messages=full_conversation,
    )
```

In the example run, the first response stopped with `tool_use`. After one round of tool results, the follow-up stopped with `end_turn` and held the final recommendation.